**Reviewing agent activity in existing monitoring tools**

To look at what an agent did next to their other systems, teams can send its activity over OpenTelemetry into monitoring tools already in use. What gets exported is a record covering each step of the agent's work, with its tool calls and their results. Anthropic names this principle "Every session leaves a full record," one of four behind the security design of Claude Managed Agents.